`AnthropicClient` is the client class of the Anthropic C# SDK for the Claude API, and it is declared in the root `Anthropic` namespace. The top-level options are found there as well. A single directive brings both into scope. Request and response types are kept elsewhere: non-beta ones in `Anthropic.Models.Messages` and beta ones in `Anthropic.Models.Beta.Messages`.

```csharp
using Anthropic; // AnthropicClient and top-level options
```